**How to build and push the Claude Gateway image for the Terraform (Cloud Run) example**

In the Claude Gateway Terraform example in anthropics/claude-code (`examples/gateway/gcp/terraform/`), Terraform creates the Artifact Registry repo but does not build or push the container image. The deploy therefore takes two passes, with the image built between them.

First, create only the repo. Terraform prints a warning about `-target`, which is expected.

```bash
terraform init
terraform apply -target=google_artifact_registry_repository.repo
```

Next, fetch the public Claude Code linux-x64 release binary, which includes the `gateway` subcommand. The version comes from `/latest`, and the file is saved as `../claude` because the Dockerfile picks it up at `gcp/claude`. Its sha256 is compared with the value in the release's `manifest.json`, and a mismatching binary is deleted.

```bash
BASE="https://downloads.claude.ai/claude-code-releases"
VERSION="$(curl -fsSL --proto '=https' "${BASE}/latest")"
curl -fL --proto '=https' --proto-redir '=https' -o ../claude \
  "${BASE}/${VERSION}/linux-x64/claude"
WANT="$(curl -fsSL --proto '=https' "${BASE}/${VERSION}/manifest.json" \
 | tr -d '[:space:]' | grep -oE '"linux-x64"[^}]*' | grep -oE '[a-f0-9]{64}' | head -1)"
[ "$(openssl dgst -sha256 ../claude | awk '{print $NF}')" = "${WANT}" ] \
  && echo "sha256 OK" || { echo "checksum mismatch" >&2; rm -f ../claude; }
```

With a verified binary in place, configure Docker for the registry, then build for `linux/amd64`, tag the image with the release version and push it. Replace `<project>` with your project.

```bash
gcloud auth configure-docker us-east5-docker.pkg.dev --quiet
docker build --platform=linux/amd64 --provenance=false \
  -f ../Dockerfile -t "us-east5-docker.pkg.dev/<project>/claude-gateway/gateway:${VERSION}" ..
docker push "us-east5-docker.pkg.dev/<project>/claude-gateway/gateway:${VERSION}"
```

The second pass is a plain `terraform apply` with no target, run once the image is in the repo.